Roofers fly a drone over each house and send the shots, 2,000 by 1,500 pixels apiece, to an app that drafts damage notes. Per-roof costs climbed when the app's Messages API calls moved from Claude Haiku 4.5 to Claude Haiku 5.5.

The two models sit in different image tiers, which set when a picture is downscaled. Claude Haiku 4.5 and earlier Haiku models use the standard tier, downscaling images above 1,568 pixels on the long edge or 1,568 visual tokens. Claude Haiku 5.5 uses the high-resolution tier, which downscales only above 2,576 pixels on the long edge or 4,784 visual tokens. A 2,000 by 1,500 pixel image costs about 2.5 times as many visual tokens on Claude Haiku 5.5 as on Claude Haiku 4.5.

The developer should recount typical photo requests with `model` set to `claude-haiku-5-5` and redo the cost estimate from those counts.